**I already created a Claude Managed Agents session and forgot the spending cap. I can attach one with a session update, can't I?**

No. A session's `budget`, the hard cap on its list-priced spend, is create-only in the Managed Agents beta. If the session was created without one, an update can't add it.

Session update does work on a budget that's already there: you can change it or remove it. So if you think a session might need a cap, include one in the CreateSession request and adjust it later:

```json
"budget": {
  "type": "limit",
  "max_list_cost": { "amount": "500", "currency": "USD" }
}
```

The `amount` is in cents, which makes this example a $5 cap. For work that needs a cap now, create a new session with `budget` set.